**The google-merchant-center-disapprovals skill**

google-merchant-center-disapprovals is a skill in the Google Merchant Center by Markifact plugin for Claude. It finds and fixes Google Merchant Center disapprovals through Markifact. The plugin's listing says to use it for disapproved or limited products, for item issues, for account-level problems, and for the countries that each Google Merchant Center issue affects.